In a monorepo, Anthropic recommends arranging Claude Code's instructions so that each team loads only its own conventions. The way to do that is to place a separate subdirectory CLAUDE.md in every team's directory. A developer who never works on a given team's code can go further and skip that team's CLAUDE.md file with the `claudeMdExcludes` setting.